Session `metadata` is the entire routing state of the Slack × Claude Managed Agents bridge in Anthropic's claude-quickstarts repository. At kickoff, when the bridge starts a session for an @mention, it sets:

```
metadata: {slack_channel, slack_thread_ts, slack_team}
```

Later, Anthropic's idle webhook arrives with only a session ID. The bridge retrieves the session, reads those keys back, and calls Slack's `chat.postMessage` on the right thread. Nothing about the route has to be stored in the bridge itself, which is what makes it stateless.